`~~knowledge base` is the placeholder, or shared cross-plugin name, for the "Docs and knowledge base" connector category in Anthropic's sales plugin. The plugin includes four servers in this category: Google Drive, Notion, Atlassian (Confluence) and Microsoft 365 (SharePoint). The Microsoft 365 one needs organization-level setup. Box, Dropbox and Guru are named as other options for the same category.